A site reliability engineer leaves Claude Code checking on a slow deployment over and over, with Claude setting its own pace. She returns from lunch to find that the checks ended after one turn that didn't arrange the next one.

She was using a self-paced `/loop`. Claude Code 2.1.319 (November 6, 2026) changed it to end when a turn finishes without rescheduling. Before that release, Claude Code scheduled a fallback wakeup in this case, so the loop continued.

To keep the old behavior, she sets an environment variable before starting Claude Code:

```bash
export CLAUDE_CODE_LOOP_KEEPALIVE=1
claude
```

With `CLAUDE_CODE_LOOP_KEEPALIVE=1`, a self-paced `/loop` turn that finishes without rescheduling gets the fallback wakeup again. Without it, the loop ends at that turn.